Couples using a wedding-planning assistant keep one thread open for months. The move from Claude Sonnet 5.5 to Claude Opus 5.6 involves changing a vendor-search tool's definition, and those long threads already contain thinking blocks.

A changed tool definition can fail the Claude Opus 5.6 prefix check, which requires the `system` prompt, `tools`, and messages before a returned thinking block to be unchanged. By default, the outcome is a 400 error. When a running conversation already has such an edit, or needs one, there are two choices.

One is to finish the thread on the current model, here Claude Sonnet 5.5, without the migration changes. The other is to have the API drop the failing blocks, by sending the header `anthropic-beta: thinking-binding-controls-2026-08-01` and setting `"prefix_mismatch_behavior": "drop_block"` inside `block_binding` in the `thinking` field. Dropping is a stopgap, because it can raise output tokens.